# Worked Example: Annotating a Query Dataset with scANVI

Suppose an annotated atlas `adata_ref` and a scANVI model trained on it, `scanvi_ref`, are already in memory, and `query_data.h5ad` holds new cells without labels. This example applies the label transfer workflow from the scvi-tools skill in Anthropic's bio-research plugin (knowledge-work-plugins repository).

Genes come first. The skill marks it as critical that the query use the same genes as the reference. The query is subset to `adata_ref.var_names`, and any reference gene that it lacks is added with zero expression and reordered to match. Counts then go into `layers["counts"]`.

Next the query is prepared and a query model is created from the reference model. Fine-tuning on the query is optional but recommended.

```python
scvi.model.SCANVI.prepare_query_anndata(adata_query, scanvi_ref)
scanvi_query = scvi.model.SCANVI.load_query_data(adata_query, scanvi_ref)

scanvi_query.train(
    max_epochs=100,
    plan_kwargs={"weight_decay": 0.0}
)

adata_query.obs["predicted_cell_type"] = scanvi_query.predict()
soft_predictions = scanvi_query.predict(soft=True)
adata_query.obs["prediction_score"] = soft_predictions.max(axis=1)
```

Called plainly, `predict()` gives cell types. With `soft=True` it gives probabilities, and the largest one for each cell becomes that cell's prediction score.

Evaluation reports the mean score, counts cells scoring under 0.5 as low confidence, and plots a UMAP colored by label and score. The neighbors are computed on the model's latent representation, stored as `X_scANVI`.

```python
print(f"Mean prediction confidence: {adata_query.obs['prediction_score'].mean():.3f}")
low_conf = adata_query.obs['prediction_score'] < 0.5

adata_query.obsm["X_scANVI"] = scanvi_query.get_latent_representation()
sc.pp.neighbors(adata_query, use_rep="X_scANVI")
sc.tl.umap(adata_query)
sc.pl.umap(adata_query, color=['predicted_cell_type', 'prediction_score'])
```